A developer at a sports archive was quoted weeks of annotation work before any software could find the players and clubs in match reports and link them. The quote assumed the classical approach. Named-entity recognition (NER) tags spans of text with labels such as PERSON, ORG and LOC, and relation extraction then classifies pairs of spans into relation types. Each traditionally requires labeled training data for the domain. The Claude Cookbook guide "Knowledge graph construction with Claude" folds both stages into a single Claude call per document. Using structured outputs in the Anthropic Python SDK, it defines one Pydantic model holding both entities and relations, passes it to `client.messages.parse()` with `claude-haiku-5-5`, and receives both lists together, with no training data needed.